After clicking through a query builder, an online shop owner presses the copy button and expects to find database code on her clipboard. What she gets is a sentence describing the report she wants.

That result is intended by the data-explorer template in the Playground plugin for Claude Code. A playground is a single HTML file whose controls generate a prompt that the user copies back into Claude. The template tells Claude to frame this prompt output as a specification of what to build rather than the raw query itself. Its sample prompt reads:

> "Write a SQL query that joins orders to users on user_id, filters for orders after 2024-01-01 with total > $50, groups by user, and returns the top 10 users by order count."

The sample states the join, two filters, the grouping and the top-10 ordering in plain language. She pastes her own version into Claude as the request.